Ingrid is writing the part of an admin tool that puts a colored badge beside each team, showing how a Plugin is set for that team. Her first draft throws an exception on any value outside a fixed list. She works at a software company on Claude Enterprise.

The value comes from the `installation_preference` field returned by the Plugins API's List Plugin Installation Settings endpoint, `GET /v1/organizations/plugins/{plugin_id}/installation_settings`. It is the setting that a target, either the whole organization or one RBAC Group, holds for the Plugin. The four named values are `required`, `auto_install`, `available` and `not_available`.

A value that the API does not yet name is returned as stored, so Ingrid's code can receive a string outside those four. She assigns a badge to each named value and displays any other value as plain text instead of failing.